# Worked example: one Monday sweep with Renewal Watcher

Suppose a legal team has deployed Renewal Watcher, the contract-deadline template for Claude Managed Agents from anthropics/claude-for-legal, and kept the default weekly cadence.

**The trigger.** The run starts in the team's own workflow engine, because the cookbook does not schedule itself. A high-volume team should set that engine to daily, and a small team can choose monthly. The Monday-morning sweep uses the first of the three steering events in `steering-examples.json`. The other two exist for ad-hoc counterparty-scoped runs and for post-signature deviation checks.

**The computation.** The `repo-reader` worker returns contract data as JSON. The `deadline-calculator` then computes over that JSON and the playbook configuration on disk, with no MCP (Model Context Protocol) or web access. Its tier, shared with the orchestrator, has the `Read`, `Grep`, `Glob` and `Agent` tools and no connectors.

**The report.** The `alert-writer` is the Write-holder, equipped with `Read`, `Write` and `Edit`, no connectors and no contact with untrusted documents. It produces `./out/renewal-alerts-<YYYY-MM-DD>.md` and emits a `handoff_request` for Slack delivery.

**Other routes.** If a post-signature deviation check is needed, a `handoff_request` can route into the `deal-debrief` agent. When renewal-time deviations have accumulated into a pattern, it can route into `playbook-monitor`. The orchestrator does the routing in both cases, since named agents never call each other directly.

**An empty result.** Now suppose the report surfaces nothing and carries its all-clear footer. That footer means the agent ran. The template's README warns that "Quiet weeks are not clean weeks": an unsurfaced contract may be missing from the contract lifecycle management system, mis-tagged, or past its notice window without the metadata showing it.